Graduate student Amara wants Claude to compare three chapter drafts that live in her Drive, and she has been pasting their text into the message box one chunk at a time. She can attach the files through the Google Drive connector instead. In the Claude chat interface, she clicks the plus sign, selects "Add from Google Drive," and either searches her recently accessed documents or pastes a document's URL. When she sends her message, Claude accesses and processes the document to inform its response. A single chat can hold multiple files, so all three drafts can go in together. The limit is size: the files must fit within the conversation's context window.